Nadia returns from a two-week vacation and wants the several sessions she used to steer from her tablet. She had shut down the terminal process serving them before leaving.

That process was `claude remote-control`, Claude Code's Remote Control server, which connects local sessions to claude.ai/code and the Claude app. Running it again in the same directory serves those sessions once more:

```bash
claude remote-control
```

The window is 30 days from when the server stopped, or the `cleanupPeriodDays` setting when that is shorter. One exception matters: if she first ran the server in this directory before Claude Code v2.1.323, the limit can still be roughly four hours. After the server is up, some sessions may show as offline. Nadia reconnects each one by opening it and sending a message.